**Reading thread names in the logs of an async Java client**

Logs from an application using the Anthropic Java SDK can show callbacks for Claude API calls on several kinds of threads, and the way each was attached explains it. If your own thread appears, the future may have been complete already when that thread added the callback. Callbacks registered through an `Async`-suffixed method like `thenApplyAsync` stay off the completion executor, which otherwise runs chained callbacks when a call finishes. Code that handles chunks from an async stream runs somewhere else again, on the `streamHandlerExecutor`.